**Finding out what a role grants in a Claude Enterprise organization**

An administrator who wants to see what a role-based access control (RBAC) role allows can ask the Claude API for that role's permissions. The request is a `GET` whose path ends in the role's ID followed by `/permissions`, with the ID filling the `rbac_role_id` path parameter. Only Claude Enterprise organizations have access to the RBAC Roles API that serves this request. The operation is named List RBAC Role Permissions.

```
GET /v1/organizations/rbac_roles/{rbac_role_id}/permissions
```